**Q: We're about to roll out Claude Desktop against our own inference provider. Can someone just post the one list of hosts I need to open?**

No single list fits every deployment. Devices that run Claude Desktop on third-party (3P) need to reach a set of hosts through your perimeter firewall, which is the corporate network control over what a device can reach. Three things decide what is in that set: the inference provider you configured, your settings, and the features you turn on.

For example, a deployment on Amazon Bedrock sends inference to `bedrock-runtime.<region>.amazonaws.com`, while one on Microsoft Foundry uses `<resource>.services.ai.azure.com`. Turning on an optional feature can add further hosts. Settle those three choices first, then build the allowlist from them.